During a restore drill at a music-licensing company, a developer loads last night's database backup into a fresh environment. The contract-matching agent's uploaded documents show up as names and sizes, yet the backup contains none of their contents.

The company runs self-hosted Claude Managed Agents with the Files API turned on, and that setup splits each file across two places. The server keeps the file's contents in your file store, which is either a bucket or a directory. The database holds the file's name, size, and owner.

A copy of the database alone captures what the files are called, how large they are, and who owns them. To be able to bring back the documents themselves, the developer adds the file store's bucket or directory to the backup plan alongside the database.